**Q: I don't write JavaScript. Does Claude Code's Code Mode mean I have to script my tasks myself?**

No. In a Code Mode session you still describe your task in a prompt, and Claude writes the JavaScript that carries it out. Code Mode is an experimental Claude Code feature, off by default, and Claude Code runs the code for you in the session. A single piece of that code can do three useful things: run commands in parallel, use one call's result in the next call, and return just the part of the output that Claude needs to read. Your side of the conversation remains a description of what you want done.